# How to start a Claude Managed Agents session from a Slack mention (Python)

The Claude Cookbook's Slack data analyst bot, published April 8, 2026, opens one Claude Managed Agents session for each Slack thread. It uses the `client.beta` methods of the Anthropic Python SDK (`anthropic>=2.0.0`) and Bolt for Python, Slack's official app framework. Below, `client` is `Anthropic()`, `app` is the Bolt app, `ANALYST_AGENT` holds the agent's `id` and `version`, `ANALYST_ENV_ID` identifies its environment, and `resources` lists any uploaded CSV to mount.

```python
try:
    session = client.beta.sessions.create(
        environment_id=ANALYST_ENV_ID,
        agent={"type": "agent", **ANALYST_AGENT},
        resources=resources,
        title="".join(c for c in question if c.isprintable())[:80],
        metadata={"slack_channel": channel, "slack_thread_ts": thread_ts},
    )
    thread_sessions[thread_ts] = session.id
    client.beta.sessions.events.send(
        session.id,
        events=[{"type": "user.message", "content": [{"type": "text", "text": question}]}],
    )
    relay_stream(session.id, channel, thread_ts)
except Exception as e:
    app.client.chat_postMessage(
        channel=channel, thread_ts=thread_ts, text=f"Analysis failed: {type(e).__name__}: {e}"
    )
```

1. **Clean the title.** A session title may be at most 80 characters long and may not contain Unicode control or format characters. Slack sometimes inserts such characters, so the code keeps only printable ones and then slices to 80.
2. **Record where to reply.** The channel and the thread timestamp go into `metadata`, so whoever reads the event stream knows which thread the session belongs to. The `thread_sessions` dictionary stores the opposite mapping, from thread to session ID.
3. **Hand over the task.** The question is sent as a `user.message` event with a text block. The agent begins working as soon as it arrives, and `relay_stream`, the bot's own function, posts progress to the thread.
4. **Report failures.** If any step raises an exception, the thread receives `Analysis failed:` followed by the exception's class name and message. The bot wraps follow-up turns in the same kind of `try/except`.